The `output_format` schema in the Claude Cookbook scheduled repository reviewer, a Python recipe for the Claude Agent SDK, declares the structure of the agent's reply. You can add the fields your alerts need, for example a severity on each finding, and the reply comes back validated against whatever you declare. One caution applies: the companion script `scheduled_review.py` holds its own copy of the schemas and of the readers that process the replies. An edit to either the notebook's copy or the script's copy has to be made in both.